`session_share_created`, `session_share_accessed` and `session_share_revoked` are three activity types in the Claude Compliance API feed at `GET /v1/compliance/activities`. The first records that a session share was created, the second that a share was accessed, and the third that a share was revoked. Their objects are `SessionShareCreated`, `SessionShareAccessed` and `SessionShareRevoked`. All three include `share_id`, a string that is optional and can be null, so code reading these activities should handle a missing or null value.